Someone who keeps API collections in Bruno and wants to find them, look inside them, change them, or run them from Claude has a plugin available for that purpose. The Claude marketplace lists it under the name Bruno, with the description "Discover, inspect, edit, and run your Bruno API collections from Claude."